The check on `details.fallback_has_prefill_claim` controls only whether the conversation grows, in the Python SDK pattern for fallback credit (Claude Messages API beta). When it's true, the cleaned partial answer is appended. The retry with the token sits outside that check and runs either way.

```python
def send(model, messages, token=None):
    return client.beta.messages.create(
        model=model,
        max_tokens=1024,
        cache_control={"type": "ephemeral"},
        messages=messages,
        fallback_credit_token=token or anthropic.omit,
        betas=["fallback-credit-2026-07-01"],
    )

def continuation(content):
    blocks = [block for block in content if block.type != "tool_use"]
    if blocks and blocks[-1].type == "text":
        blocks[-1] = blocks[-1].model_copy(update={"text": blocks[-1].text.rstrip()})
    return {"role": "assistant", "content": blocks}

response = send("claude-opus-5-5", messages)
details = response.stop_details
if details and details.type == "refusal":
    token = details.fallback_credit_token
    if details.fallback_has_prefill_claim:
        messages = [*messages, continuation(response.content)]
    response = send("claude-opus-4-8", messages, token)
```